`limit` sets the page size on both endpoints of Claude Platform's Usage and Cost Analytics API (beta), measured in rows. Leaving it unset gives 20 rows per page, and the highest allowed value is 1,000. There is one exception on `/v1/organizations/analytics/cost`: when results are split by `cost_type` or `token_type`, the extra rows that the split produces are not counted toward `limit`. A response with such a split may therefore be longer than the number requested.